**Auditing an agent without altering it**

Checking a Claude Managed Agents (beta) configuration against Anthropic's secure deployment guide need not put that configuration at risk. Claude Code can inspect the agent plus its vaults and environments, leave all of them untouched, and return recommended values for the settings that should change, as well as questions left for you. Once Claude Code is up to date and the `ant` CLI is configured for that agent's workspace, run this command from the bundled Claude API skill:

```text
/claude-api managed-agents-secure
```